**Worked example: introducing a new flag with GrowthBook Skills**

Suppose a developer wants to put a new feature behind a feature flag and release it gradually. The marketplace listing for the GrowthBook Skills plugin says that such work can be done without leaving the editor: the skills connect directly to the GrowthBook REST API and are driven by natural-language commands. Their coverage spans flag creation, targeting, rollouts, experiment design, dependency auditing and stale flag cleanup.

The developer first configures GrowthBook API credentials and then creates the flag:

```
/growthbook:gb-setup
/growthbook:flag-create
```

Creation comes with collision-safe key validation, which guards against the new flag's key clashing with one already in use. Once the flag exists, the other flag management skills apply. The developer can switch environments on or off and set targeting rules for who receives the feature. For the gradual release, a progressive rollout can be configured with metric guardrails. Draft revisions and approvals are managed through the same group of skills.

Later the developer considers altering the flag and wants to know what else is connected to it:

```
/growthbook:flag-graph
```

This command visualizes flag dependencies. The dependency graph skill traces three kinds of connection: prerequisites, reverse dependencies and linked experiments. Together they let the developer assess the blast radius, or reach, of the change before making it.